Keyless Azure AI Foundry is an option of the Claude Office add-in in which every user signs in with their own Entra identity, so the Foundry resource key is never distributed. In place of the API key, the admin captures `azure_resource_name`, `entra_sso=1`, `graph_client_id` (the organization's own Entra app), `entra_scope=https://cognitiveservices.azure.com/.default` and `gateway_auth_source=entra`. Two grants are required: the Entra app needs the Azure Cognitive Services `user_impersonation` permission, and each user needs the **Cognitive Services User** role on the resource.